**Tracking parallel subagent work in the Claude Agent SDK**

When a main agent hands subtasks to subagents, an application may want to follow those parallel tasks and combine their results. The Claude Agent SDK supports this through hooks, callbacks that it invokes at defined moments of the agent loop. One event marks the spawning of a subagent and another marks its completion. Their names are `SubagentStart` and `SubagentStop` respectively, and each is available in Python as well as TypeScript.